Building a support assistant on the Claude Code SDK, Viktor writes a wish list: keep sessions, know when a permission was refused, stop a request when a user clicks cancel, search a folder in a custom location, and expose his own functions to Claude.

The SDK gained all five in August 2025, across three Claude Code releases. Version 1.0.77 (August 14, 2025) added session support and permission denial tracking. Version 1.0.82 (August 16, 2025) added request cancellation and a new `additionalDirectories` option to search custom paths, which fits his extra folder. Version 1.0.94 (August 27, 2025) added custom tools as callbacks, the route for his own functions.

Viktor should note the later rename: version 2.0.0 (September 29, 2025) announced that the Claude Code SDK was now the Claude Agent SDK.